**I assumed every message I yield gets its own reply. My user typed two quick messages while Claude was busy and got one answer back. Is the TypeScript Agent SDK dropping something?**

Nothing has to be dropped for that to happen. In a streaming-input session, where an async generator is the `prompt` of `query()`, messages that you push while Claude is responding can share one response. One reply per message isn't guaranteed.

You can control this in two ways. To choose when Claude reads a message pushed during a response, set that message's `priority` field. To have Claude answer each message in a response of its own, make the generator wait for the previous response's result message before it yields the next user message.